A marketing coordinator at a bike-touring company has two subject lines for the spring announcement. Last time he compared versions, one pulled slightly ahead, and he could not tell whether the gap meant anything or was chance.

For teams sending through Brevo, the `brevo-ab-testing` skill addresses this. It ships in Brevo Skills – Automations.app, a 12-skill plugin in the Claude marketplace. An A/B test compares two versions of something to see which performs better. The plugin's listing gives the skill three jobs: designing A/B tests for Brevo email campaigns, choosing appropriate success measures, and avoiding declaring winners from noisy data. The third job speaks directly to the coordinator's doubt about his earlier result, and the second helps settle what "better" should mean for the spring email. He gets the skill by selecting "Add to Claude" on the plugin's marketplace page.